Every month a clinical researcher assembles the same progress summary, and she does it by habit. When she asks an AI to list the steps, she gets a vague outline that misses how she actually works.

AI Fluency for Scientists (beta), a Claude Academy course, suggests this prompt for Claude:

```
Here is a workflow I repeat: [your workflow]

Ask me up to five questions about how I do it. Then break it down into steps. Be extremely specific and granular in your steps. Answer in a table: the step, its inputs, its process, its outputs, and how I would check that the step went right.
```

She replaces the bracketed text with her own workflow and answers Claude's questions. The prompt asks for a table that includes a way to check every step, and she compares that table with a list she wrote herself.